A QA tester files a bug against a support chatbot built on Claude Sonnet 5.5: on simple greetings and one-line questions, the reasoning pane shows nothing, and the test that expects reasoning ahead of every answer fails. Harder questions pass.

This is expected with adaptive thinking, the form of extended thinking that Claude Sonnet 5.5 (`claude-sonnet-5-5`) uses. The model decides how much to think for each request, and it can decide that a prompt needs no thinking at all. The response then simply has no `thinking` block. That outcome is most likely on easy prompts and at lower effort, the level set through `output_config={"effort": ...}`.

The fix is to check each block's type in the Anthropic Python SDK rather than assume that reasoning is there:

```python
for block in response.content:
    if block.type == "thinking":
        print(block.thinking)
    elif block.type == "text":
        print(block.text)
```